**Q: Which tool names should I know for managing agents with ThunderPhone in Claude?**

The ThunderPhone connector, which gives Claude access to your workspace on ThunderPhone's voice AI platform, includes these tools for the agents themselves: `create_agent`, `get_agent`, `deploy_agent`, `duplicate_agent`, `delete_agent` and `discard_agent_draft`. Knowledge bases, which can be attached to an agent, are handled with `create_knowledge_base` and `add_knowledge_document`. For testing, there are `create_test_scenario` and `generate_test_scenarios`. Two of the agent tools cover actions that ThunderPhone's listing guards: deleting an agent and discarding a draft each need a second confirmation step before anything changes.